To log how much each context editing strategy removed from a Claude API request, look at two numbers per entry in the response's `context_management.applied_edits`. The token total has the same name for either strategy, `cleared_input_tokens`. The item count differs: turns of thinking appear as `cleared_thinking_turns` in a `clear_thinking_20251015` entry, and tool uses appear as `cleared_tool_uses` in a `clear_tool_uses_20250919` entry. Context editing is in beta and uses the `context-management-2025-06-27` header. This JSON entry records 8 tool uses and 50,000 tokens:

```json
{"type": "clear_tool_uses_20250919", "cleared_tool_uses": 8, "cleared_input_tokens": 50000}
```